Monthly spending beyond included seat usage can be capped at three levels on a seat-based Claude Enterprise plan: for individual members, for a seat tier, or across the entire organization. The prompt to choose these limits appears during setup, immediately after an Owner or Primary Owner logs in and clicks "Enable". The feature being enabled there is Usage credits, which keeps members working once their seat's allowance is spent.